800 characters and 2 line breaks are the thresholds for marking a paste: text that exceeds either one is marked so that Claude can distinguish it from typed input. Pasted text also loses its invisible Unicode formatting and tag characters, with a notice, while other text is cleaned of them before sending. Both behaviors came to the VS Code chat box in Claude Code 2.1.280.